How much does the wording of a short request matter? A product analyst asks himself this before sending his findings upstairs, because adding detail to a simple instruction feels like extra typing.

Anthropic's Claude Cowork Product Guide puts a figure on it. It says "Write a summary" is ten times weaker than "Write a one-page summary for our VP of Product that leads with the recommendation and keeps the background to a single paragraph."

The stronger prompt adds four pieces of information. It sets the length at one page, names the reader as the VP of Product, says the recommendation comes first, and limits the background to one paragraph. The comparison illustrates the guide's advice to be specific about output, covering format, length, audience, and tone. The analyst can reuse that sentence with Claude Cowork, swapping in his own reader and limits.